**All my fallback models errored during a stream. Why did I get a refusal instead of an exception?**

*Expected the last error to be thrown. Java SDK, `BetaRefusalFallbackInterceptor`.*

That's how streaming works in the client-side refusal fallback middleware (beta). A fallback request that fails is skipped, and the refusal's credit token moves on to the next entry in your list. Once every entry has failed, what comes back to you is the refusal.

Your expectation matches the non-streaming rules, where the Java, Python, and TypeScript SDKs raise the error from a failed retry. For streams, check for `stop_reason: "refusal"` even when you have a long fallback list. One cause of failed entries is an unsupported effort level or `speed`, which returns that model's 400 error because the middleware doesn't adjust those settings.